An operations engineer at a bike-rental company reads her agent's logs and sees forty inventory lookups. She cannot tell which ones Claude requested itself and which came from a script that Claude wrote, so she has been guessing from timestamps.

With programmatic tool calling (PTC) in the Claude API, which lets Claude's code call tools from the code execution environment, each `tool_use` block has a `caller` field that answers this. In the Claude Cookbook's Python tutorial of November 24, 2025, which uses the beta messages API with `advanced-tool-use-2025-11-20`, the type is `"code_execution_20250825"` for a call from code and `"direct"` for a call by the model:

```python
tool_name = block.name
caller_type = block.caller["type"]
if caller_type == "code_execution_20250825":
    print(f"[PTC] Tool called from code execution environment: {tool_name}")
elif caller_type == "direct":
    print(f"[Direct] Tool called by model: {tool_name}")
```

A tool can receive both kinds of call when its `allowed_callers` is `["direct", "code_execution_20250825"]`. Tools without `allowed_callers` default to model-only invocation.